**Decision guide: which Crossbeam Skills skill fits the question?**

Crossbeam Skills, a plugin in the Claude marketplace, bundles skills that use partner data from Crossbeam. Four of them answer distinct questions, and the descriptions in the plugin's listing show how to tell them apart.

**"How do I get Crossbeam data into another system?"** Choose `crossbeam-api-guide`. It decides whether the REST API, Webhooks/Signals, the MCP server or the in-app AI Chat is the right way in, and it directs you to the exact docs and scopes for that route.

**"Which partner can help me with this account?"** Choose `crossbeam-co-sell-copilot`. It is meant for a rep who wants to win an account, unblock it or break into it. The skill finds who can help, works out the specific co-sell play (the plan for selling with that partner) and drafts the outreach that gets it moving.

**"Which prospects should I be working now?"** Choose `crossbeam-ecosystem-prospecting`. By crossing your prospects against your partners' customers, it builds a ranked prospecting list with reasoning attached: which prospects merit attention now, why each one does, and the warm way in.

**"Which of the accounts on my list show the strongest partner signals?"** Choose `ecosystem-powered-pipeline-prioritization`. It scans a configured list of accounts for partner deal activity, overlap populations and recent partner movements, then orders the accounts by signal strength.

A quick test is to ask what you want back: an access method, a partner and a play, a prospect list, or a ranking of configured accounts.